**"Always allow" limits and personal Microsoft accounts**

"Always allow" is a tool permission under which Claude may use a tool without asking anyone first. Claude's Microsoft 365 connector places limits on choosing it for certain tools, but those limits don't apply to personal Microsoft accounts such as Outlook.com, Hotmail, Live, or MSN, which are connected on Free, Pro, Max, and Ultra plans. The exemption is specific to those limits: write tools on personal accounts remain subject to attribution, rate limits, and the attachment restriction.